**Q: I'm in sales and I keep pinging our legal team to ask where my request is stuck. They use Chamelio. Could Claude just tell me instead?**

With the Chamelio connector, Claude can report on that kind of status. It can show which legal tasks are in progress, what step each task is waiting on, and who is involved. Chamelio's marketplace listing gives a matching example prompt: "which NDA requests are still waiting on legal review?" (an NDA is a non-disclosure agreement). Two conditions apply. Every tool in the connector runs as the signed-in Chamelio user, and the organization's Chamelio admin has to turn on Chamelio's MCP feature before the connector works in Claude.